The Office `Wef` folder on Windows holds more than cached manifests. The Claude for Office add-in's chat history, skills, MCP registrations and memory live inside the same tree, at `%LOCALAPPDATA%\Microsoft\Office\16.0\Wef\webview2\…`, so deleting the folder is destructive and Anthropic cannot restore what is lost. The `debug` command of the claude-for-msft-365-install plugin says that if anyone is about to wipe the folder, the plugin's `:export-data` command should be run first.